Two developers at a museum-audio-guide company share the job of configuring Claude in Slack. One wrote a handful of scripts; the other describes channels in Terraform. They want that code, and not whoever clicked last, to determine Claude's settings.

For the Claude Tag API, both approaches count as a "pipeline": the term covers the scripts or Terraform configuration that call the API. The organization setting that makes the pipeline the main source of Claude's settings is Claude Tag read-only mode. It works by having claude.ai and Slack refuse most manual changes by people, with some exceptions, while API endpoints respond exactly as before.

To adopt it, they ask an organization owner to turn on **API / Terraform read-only mode** on the **Advanced** tab of Claude Tag's **Slack** page in claude.ai. The Claude Tag API is in beta and available only to Claude Enterprise organizations.